**My MCP server requires a login, yet the teammate's PR I'm reviewing defines a Claude Managed Agents agent with no secret anywhere in `mcp_servers`. Did they forget a field?**

They didn't. Authentication for an MCP server stays out of the agent definition. The entry describes the server with `type`, `name` and `url`:

```json
"mcp_servers": [
  { "type": "url", "name": "my-tools", "url": "https://my-mcp-server.example.com/sse" }
]
```

Credentials are kept in a vault, and the vault is attached later, when the session is created. The part of the PR to check is the `POST /v1/sessions` body, which should include:

```json
"vault_ids": ["vlt_abc123"]
```

That vault contains the credentials for the MCP server's URL. Both the agent and session requests send the `anthropic-beta: managed-agents-2026-04-01` header.